Element references such as `ref_2` come back in the result of `read_page`, a member of Claude's browser use toolset (`browser_toolset_20260801`). Once a result includes a line like `link "Getting started" [ref_2]`, Claude holds something it can act on. In an exchange with `claude-opus-5-6`, the next turn can click `ref_2` to open the getting-started page, with no need to find the link in a screenshot beforehand.